**`aud` and replay checks in Enterprise Managed Auth**

The `aud` claim of an identity assertion has to be the issuer of the connector's own authorization server. An identity assertion is the signed JWT that Claude exchanges for an access token in Enterprise Managed Auth, the auto-connect feature on Claude Team and Enterprise plans. Any other `aud` value means the authorization server must refuse the assertion. The server must also refuse an assertion that is presented a second time. A connector developer confirms both refusals before launch.